**Decision guide: build, connect, scale or gate tools in the Claude Agent SDK**

The Claude Agent SDK, in both Python and TypeScript, offers several ways to shape what Claude can do with tools. Four common questions point to four different features.

*Is the capability your own logic?* Write a custom tool with the `@tool` decorator in Python or the `tool()` helper in TypeScript, wrap it in the SDK's in-process MCP server, and pass that server to `query()`. This suits domain-specific logic, your databases and the APIs you call.

*Is the capability something like filesystem, GitHub or Slack access?* You may not have to build it. An Agent SDK application can connect to external MCP servers, such as filesystem, GitHub or Slack servers, in place of writing those tools itself.

*Has your own server grown to dozens of tools?* Use tool search. It postpones loading tools until the point where Claude needs them, and it is enabled by default, so a `ToolSearch` call can appear in the message stream.

*Should some calls run unattended while others wait for approval?* Permission configuration handles this: it determines which tools run automatically and which require approval. Adding a tool to the allowed tools pre-approves it. Here `converter_server` is an in-process server holding a `convert_units` tool:

```python
from claude_agent_sdk import ClaudeAgentOptions

options = ClaudeAgentOptions(
    mcp_servers={"converter": converter_server},
    allowed_tools=["mcp__converter__convert_units"],
)
```

In the TypeScript SDK, you can require approval for Claude's calls to a tool, or block them, by adding a `permission_policy` for that tool to the config object returned by `createSdkMcpServer()`.